**A flat per-seat fee with usage limits included**

Some Claude Enterprise organizations pay a flat amount each month for every seat, with usage limits included in that amount. Anyone at such an organization who needs the actual prices gets them from Anthropic's Sales team or from the organization's Anthropic Contact. This arrangement belongs to the older seat-based Enterprise plans, whose legacy Standard and Premium seats are no longer available for new contracts.